An engineer on a warehouse inventory tool wants the activity log of a long agent run to survive dropped connections, with no step missing and no step written twice.

In Claude Managed Agents, the session event stream doesn't replay missed events, so a lossless reconnect has three steps. Open the stream first, so that it buffers on the server. Read the full history before consuming anything live. Then tail the stream, skipping IDs already handled. In the TypeScript SDK, with `handle` as the app's own logging function:

```ts
const seenEventIds = new Set<string>()
const stream = await client.beta.sessions.events.stream(session.id)

for await (const event of client.beta.sessions.events.list(session.id)) {
  if (!event.processed_at) continue
  seenEventIds.add(event.id)
  handle(event)
}

for await (const event of stream) {
  if (!('id' in event)) continue
  if (!seenEventIds.has(event.id)) {
    seenEventIds.add(event.id)
    handle(event)
  }
  if (event.type === 'session.status_terminated') break
  if (event.type === 'session.status_idle' && event.stop_reason.type !== 'requires_action') break
}
```

The `seenEventIds` set absorbs the overlap as the live stream catches up with the history.